**Q: I manage our training programme in Oneteam. My understanding is that Claude's connector can show me which specific employees are overdue on a course, not just totals. Is that correct?**

That is correct. The Oneteam connector lets Claude track completion of academy courses in four states: starting, progressing, finished and overdue. Tracking can be organisation-wide or per course, and it goes down to individual users, so the overdue people on a given course can be identified. Claude can also list courses, inspect a particular one, and read the feedback that learners have left. The connector's tools for this include `list_academy_courses`, `get_academy_course`, `get_course_feedback` and `get_academy_progress`.